Yuki picked a model with a 1 million token context window in Claude Code so she could work through a huge analytics codebase in one sitting. At roughly 400K tokens, her conversation was replaced by a summary, and she wondered whether she had selected the wrong model.

Her choice may be fine. A Claude Code session on a 1M model can compact well before 1M, near 400K tokens. Compaction summarizes the conversation history, and the point where it runs automatically depends on the model and configuration. The models supporting 1M are Fable models, Sonnet 5 and later, Haiku 5.5, Opus 4.6 and later, and Sonnet 4.6, with availability by plan. To control how full the window gets before the automatic pass, Claude Code has `/autocompact`, which takes a token count:

```
/autocompact 500k
```